Fallback models on Claude Platform are the models that can take over a request after it has been refused. The reference topic called Fallback models answers two questions about them. It identifies which models are able to take over a refused request, and it specifies what a developer changes in the request when one of them does.